**What a token costs in Claude Code**

Lydia Hallie's article "Maximizing the value of your Claude Code sessions," which Anthropic published on August 14, 2026, begins its account of cost with inference. Billing is per token, but Hallie explains that the money pays for the time a GPU, a TPU or other hardware spends running the model over those tokens. Three things set how much of that time a token takes: the model being run, the token's direction (input going in or output coming out), and whether it was cached.

The model acts as a multiplier. A bigger model does more work on input and output alike, so every other cost scales with its price. Hallie advises reserving a larger model for problems that are hard or ambiguous and giving routine work to a smaller one.

Direction matters because a request passes through the GPU in two phases. In prefill, the model reads its input tokens: the system prompt, the `CLAUDE.md` file, the user's message, the files Claude has read and the output of commands it ran. In decode, it writes output tokens, which cover its thinking, its tool calls and the text the user sees. Decode proceeds one token at a time, so a 200-token response takes 200 runs of the model in sequence. Each output token therefore occupies the GPU much longer than an input token, and output is priced at roughly 5x input.

Hallie does not define efficiency as using fewer tokens overall. The goal in the article is that the tokens a session spends go towards the thing the user asked for.